Ines, a freelance developer, keeps work notes through Claude Code. All of her sessions write into one log file, and she can no longer tell which entry came from which session. Typing a new file name by hand each time has become tedious.

The `${CLAUDE_SESSION_ID}` variable fits her need. Inside a Claude Code skill's content it expands to the current session ID, which is useful for logging, for creating session-specific files, and for correlating skill output with sessions.

```yaml
---
name: session-logger
description: Log activity for this session
---

Log the following to logs/${CLAUDE_SESSION_ID}.log:

$ARGUMENTS
```

When she types `/session-logger finished the invoice page`, Claude Code replaces `${CLAUDE_SESSION_ID}` with the ID of the session she is in and `$ARGUMENTS` with the text she typed. Claude is then instructed to write the note to a log file named after that session.